**A pasted line that became a command**

Jonas, a technical writer, copied a line from a teammate's chat message and pasted it into Claude Code's empty prompt, intending to ask what it does:

```bash
! git status
```

The prompt switched to a different input mode, which he had not expected.

That is shell mode, where Claude Code runs shell commands directly without going through Claude. Pasting text that starts with `!` into an empty prompt enters shell mode automatically, matching what happens when `!` is typed. It makes shared `!` commands ready to run after a paste.

Since Jonas wanted to ask a question instead, he needs to leave the mode. On an empty prompt, `Escape`, `Backspace` or `Ctrl+U` exits shell mode, so he removes the pasted text first and then presses one of those keys.